**Why Claude chat history in web Office is temporary**

Chat history kept in a browser session of Office on the web can disappear whenever the browser decides to evict third-party storage, so users should regard it as temporary. The storage counts as third-party because the Claude for M365 add-in is loaded in a cross-origin frame. It can be partitioned or evicted by controls such as tracking prevention and policies that block third-party cookies.